**Q: What does a Bash hook script that stops `rm -rf` in Claude Code look like? I still want plain `rm` to work.**

Save this as `.claude/hooks/block-rm.sh` (macOS/Linux, executable, `jq` on the `PATH`) and run it from a `PreToolUse` hook:

```bash
#!/bin/bash
COMMAND=$(jq -er '.tool_input.command // ""') || {
  echo '{"hookSpecificOutput": {"hookEventName": "PreToolUse", "permissionDecision": "deny", "permissionDecisionReason": "Hook could not read its input"}}'
  exit 0
}

if echo "$COMMAND" | grep -q 'rm -rf'; then
  jq -n '{
    hookSpecificOutput: {
      hookEventName: "PreToolUse",
      permissionDecision: "deny",
      permissionDecisionReason: "Destructive command blocked by hook"
    }
  }'
else
  exit 0
fi
```

The first `jq` call pulls the command from the stdin JSON, and `grep` looks for `rm -rf`. On a match, `jq -n` prints the deny decision. Something milder such as `rm file.txt` falls to `exit 0`, so the hook gives no decision and the normal permission flow applies.